Finding zero blocking patents says little when no patent database was available to search. What should follow such a result is a formal search, and the empty list is not a basis for deciding to launch. The `fto-triage` skill, which handles freedom-to-operate triage in the ip-legal plugin of Anthropic's claude-for-legal repository, prescribes this step whenever no patents were identified and no database access existed.